To stop an outdated network limit from being restored unnoticed, an operator has two options: place the `policy/` directory where the agentpolicy account is unable to write ceilings, or introduce a serial number that verifiers check against the ledger, the audit log. The precaution matters because nothing in a ceiling's signature records a serial or a date, so a previous ceiling (the signed maximum of an agent kind's network access) passes verification if it is restored along with its old signature. The architecture document of Anthropic's openshell-policy quickstart calls this problem ceiling rollback.